The chief financial officer of a software company is told that month-end is getting smoother, and he asks what numbers would prove it. The close-management skill in Anthropic's finance plugin lists five metrics to track over time, each with a target.

Close duration counts business days from period end to hard close, when statements are finalized; it should reduce over time. Adjusting entries after soft close, the point when journal entries are finalized, are those posted during management review and should be minimized. Late tasks, completed after their deadline, have a target of zero. Reconciliation exceptions, the reconciling items that require investigation, should reduce over time. Restatements or corrections, meaning errors found after close, also have a target of zero.

So two metrics aim at zero, two at steady reduction and one at a minimum. The skill is not financial advice, and qualified financial professionals should review close activities.